After a new security baseline reaches the agency's Windows laptops, a program assistant sees **A Windows security policy is blocking Claude's workspace** in Claude Desktop, which is connected to Claude for Government. The systems administrator who owns the baseline needs to know which of its many rules is responsible.

The message comes down to a Group Policy or MDM (mobile device management) policy applied to the device, and to how it treats this group:

```
NT VIRTUAL MACHINE\Virtual Machines
```

Two configurations produce the message. The policy may assign the **Log on as a service** right without including that group, or it may list the group under **Deny log on as a service**. The administrator checks the applied policies for both conditions, then follows the Claude Desktop guidance titled "Windows security policy blocks the Cowork workspace". This message applies to Windows devices.